A contractor has built her Zoom chat client and attached a message handler, yet nothing is listening, and she also wants a way to confirm where the app ends up running. The Rivet getting-started pattern in the Zoom plugin of Anthropic's knowledge-work-plugins repository shows the last step. After registering the event handler on the Zoom Rivet `TeamChatClient`, it starts the server and logs its address:

```javascript
teamchatClient.webEventConsumer.event("chat_message.sent", ({ payload }) => {
  console.log("event", payload);
});

const server = await teamchatClient.start();
console.log("rivet server", server.address());
```

The awaited `start()` call gives back a `server`, and `server.address()` is what gets printed. In the pattern these lines sit inside an async function, with the handler registered first and `start()` called afterwards.